**Three layers around one sentence of tool output**

The sentence "All 42 tests passed." is nested three times before a Go client returns it as the result of a Claude Managed Agents custom tool. It goes into a text block, the block goes into a content union, and the union goes into a slice. Never build this for a call whose `evaluated_permission` is `deny`, and confirm an `ask` before running the tool. In the beta SDK types the layers are `BetaManagedAgentsTextBlockParam`, the `OfText` variant and the `Content` field.

```go
block := &anthropic.BetaManagedAgentsTextBlockParam{Text: "All 42 tests passed."}
params := &anthropic.BetaManagedAgentsUserCustomToolResultEventParams{
    CustomToolUseID: "sevt_abc123",
    Content: []anthropic.BetaManagedAgentsUserCustomToolResultEventParamsContentUnion{{OfText: block}},
}
```